**Porting notes: moving a Managed Agents tool handler from Python to Java, PHP, C# or Go**

A handler for Claude Managed Agents (beta, header `managed-agents-2026-04-01`) answers the tool requests of subagents, the agents that work in their own session threads inside a multiagent session. When you move one from Python to another SDK, the logic carries over, but several field names change.

| Python | Java | PHP | C# and Go |
| --- | --- | --- | --- |
| `tool_use_id` | `toolUseId` | `toolUseID` | `ToolUseID` |
| `custom_tool_use_id` | `customToolUseId` | `customToolUseID` | `CustomToolUseID` |
| `evaluated_permission` | `evaluatedPermission` | `evaluatedPermission` | `EvaluatedPermission` |

Java and PHP share one spelling for the permission field but differ on the ID fields: Java ends them in `Id`, and PHP ends them in `ID`.

Three behaviors should survive the port.

*Two response events.* A permission request is answered with `user.tool_confirmation`, which carries the tool use ID. A custom tool's output goes back as `user.custom_tool_result`, which carries the custom tool use ID. You don't route either one yourself, because the server delivers it to the subagent's thread.

*Timing of confirmations.* On the primary stream, a subagent's `session.thread_status_idle` event can precede the `agent.tool_use`, `agent.mcp_tool_use` or `agent.custom_tool_use` events named in its `stop_reason.event_ids`. Confirming a call before its event has arrived can produce a 400 error. The ported code should confirm a call when that call's own event shows up on the primary stream with an evaluated permission of `ask`.

*Deduplication.* One response can appear on both the primary thread and the subagent's thread, each copy with its own `id` (`ID` in C# and Go). Pair the copies by `type` (`Type` in C# and Go) together with the tool use ID or custom tool use ID.